The infrastructure lead for a university course-catalog search tool manages pods on Google Kubernetes Engine (GKE). She would like them to call the Claude API, but she does not want to create and link a Google service account for each Kubernetes service account.

That link is optional for Workload Identity Federation (WIF), the Claude Platform feature that exchanges a workload's identity token for a short-lived Claude API access token. GKE pods can use the cluster's own OpenID Connect (OIDC) issuer together with a projected `serviceAccountToken` volume. The issuer URL has this form:

```text
https://container.googleapis.com/v1/projects/PROJECT/locations/REGION/clusters/CLUSTER
```

She fills in her project, region and cluster name. This path relies on a cluster-specific issuer in place of `accounts.google.com`, so it follows the WIF pattern for Kubernetes. The alternative, binding through the `iam.gke.io/gcp-service-account` annotation, yields Google-signed tokens under the single Google issuer shared with Cloud Run and Compute Engine.